**One model name across cloud providers in telemetry**

Alice prepares the monthly AI spending report for a company whose teams use Claude Code through different providers. In her monitoring data the same model shows up under different names, so she maintains a spreadsheet that maps them together before she can total anything.

OpenTelemetry, the monitoring data that Claude Code can export, now carries a common name. Claude Code 2.1.345, released December 10, 2026, added `canonical_model`, which names a model the same way on every provider. Alice can group her queries by `canonical_model` in place of the spreadsheet.

That release added more to OpenTelemetry: each request's cost, each request's context window size, and an event for plugins that don't load. The cost figure feeds her report directly, and the plugin event lets her colleagues in IT spot failed plugin loads. Data includes these additions from version 2.1.345.